A finance team's automation developer is building an overview table of the company's Anthropic Workspaces. Before choosing columns, she needs to know what Terraform can tell her about each one.

In the public beta Anthropic Terraform provider, each entry in the `items` list of the `anthropic_beta_workspaces` data source has eleven read-only attributes. `id` and `name` identify the Workspace. `created_at` and `archived_at` are RFC 3339 datetime strings, and `archived_at` is `null` if the Workspace is not archived. `display_color` is the hex color code that represents the Workspace in the Anthropic Console. The others are `tags`, `compartment_id`, `external_key_id`, `user_profile_id`, `data_residency` and `inference_data_privacy`; Terraform reads the last only if `efs-2026-10-01` is in `betas`.

```hcl
data "anthropic_beta_workspaces" "listing" {
  include_archived = true
}

output "archive_dates" {
  value = { for w in data.anthropic_beta_workspaces.listing.items : w.id => w.archived_at }
}
```

This output maps each Workspace ID to its archive time, or to `null`.